To list your organization's oldest user profiles first on the Claude API, keep the default sort field, creation time, and switch the direction to ascending. To sort by name instead, change the field; the direction remains descending unless you set it too. On List User Profiles, the beta endpoint `GET /v1/user_profiles`, the field is chosen with `order_by` (`created_at` or `name`) and the direction with `order` (`asc` or `desc`).

```
GET /v1/user_profiles?order=asc
```